**Why Cowork may start out off**

In a Claude Team or Enterprise organization where **Chat** and **Cowork** are separate options, the starting state of Cowork depends on whether the organization has enabled HIPAA. With HIPAA enabled, the default is off, so Cowork stays unavailable until an Owner or Primary Owner turns it on. Without HIPAA enabled, the default is on, and no owner action is needed to make Cowork available to the organization.